After merging two queues, an inventory cataloging app for museums submitted a bulk job of 500 object descriptions. The developer then noticed that twelve entries came from the live queue and were still flagged for a museum to pay. Her first instinct was to treat the entire run as lost and resubmit everything.

Resubmitting the whole job isn't needed. The flag belongs to Linked billing, a beta Claude Platform OAuth feature that charges a customer's own Claude organization, and Message Batches can't bill customers. The Claude API refuses only the requests marked for the customer. Each of those gets an `errored` result with an `invalid_request_error`, while the batch's other requests run as usual.

She can collect the twelve `errored` results and send those requests again as self-paid, with `bill_to` set to `self` or without `billing_policy`.